When a Python program calls the Claude API and its developer wants log output from the client library itself, the Anthropic Python SDK can supply it by way of Python's standard `logging` module. Turning this on is a matter of the environment: give the variable `ANTHROPIC_LOG` the value `debug`, or alternatively `info`, so the setting reads `ANTHROPIC_LOG=debug` or `ANTHROPIC_LOG=info`.